Was the advisor throttled, short of capacity, or too slow? The Messages API's beta advisor tool, which runs an advisor model server-side on behalf of an executor model, separates these cases in the `error_code` of the tool result. A sub-inference that ran out of time reports `execution_time_exceeded`. One that met capacity limits reports `overloaded`. One that was rate-limited reports `too_many_requests`. In each case the problem lies with the advisor's own inference, and the request itself does not fail.